**Q: I'm setting up the stress-test bakeoff from the Claude Code Migration Kit. Can Translator B simply get a second checkout of the repo, with a note to ignore the rulebook?**

No, both parts break the setup in `prompts/03-stress-test.md`. Translator B is the baseline that the rulebook-following Translator A gets compared against. B receives a scratch directory outside the repo holding only copies of the source files under test. It is deliberately not a checkout, so the rulebook and inventory aren't on disk to find. B gets a single instruction: port the files the way a fluent engineer of the target language would write them natively. A note about ignoring the rulebook would also spoil it, since B must never see the rulebook or learn that it exists. One glimpse and B stops being a baseline.